When Aiko plots her novel aloud, she speaks slowly and often stops mid-sentence to find a word. She has been rushing her sentences while talking to Claude, afraid that any silence will be taken as her cue to stop.

She can slow down. In the hands-free mode of Claude's voice mode, the default setting in which Claude listens continuously, Claude is designed to handle natural pauses without cutting the speaker off. Aiko can talk at her own pace.

An interruption can still happen. If Claude begins answering before she is done, she simply starts speaking again, and Claude will stop and listen.

Hands-free mode works best in quiet environments, so her study is a better place for it than a café. Voice mode is a beta feature on all plans, on mobile, Claude Desktop, and the web.